The communication template library that Claude produces in Claude Academy's volunteer management example contains 12 ready-to-use email and message templates. They cover welcome sequences, training reminders, monthly newsletters, check-in requests, appreciation messages, event invitations and emergency communications. Along with its text, each template carries guidance on customizing it and a suggested schedule for sending it.